**Troubleshooting: usage appears under an unexpected `product` value**

These entries apply to `group_by[]=product` on `GET /v1/organizations/analytics/usage`, the Claude API's beta token usage endpoint. It takes an API key with the `read:analytics` scope or an Admin API key and is unavailable to organizations with HIPAA readiness enabled.

Values of `group.product` include `chat`, `claude_code`, `cowork`, `office_agent`, `claude_in_chrome`, `claude_design`, `claude_tag` (Claude Tag, the Claude product in Slack), `chat_cowork_unified`, `claude_meetings`, `science` and `cc_security_autopatch` (work that Claude Security runs for the organization).

**A member's usage is missing from `chat` and `cowork`.** Check whether that member turned on Chat and Cowork unified, which puts Cowork's features inside claude.ai chat. Their chat and Cowork usage is then reported as `chat_cowork_unified`. That value is accepted as a filter only where Chat and Cowork unified is available.

**`claude_meetings` looks too small.** The value covers work that Claude Meetings runs for the organization rather than for a user account. Some of that work lands under `claude_code`, including work from before the organization's reports began to show `claude_meetings`. Other Claude Meetings usage, such as Claude using a member's connectors in a meeting, counts as the member's own usage.

**`science` doesn't reflect all Claude Science activity.** The value stands for Claude Science, but use of the Claude Science plugin in chat and Cowork can show up under `chat`, `cowork` or `chat_cowork_unified`.

**A row shows null or "other".** Null can mark usage that can't be attributed to a known surface, and some unattributed usage is reported as "other". The field is also null whenever `product` is absent from `group_by[]`.